`/mnt/session/uploads/` is the root under which Claude Managed Agents (beta) places every file resource of a session. An entry's `mount_path` is optional and should be absolute when given, but it is resolved beneath this root. This TypeScript entry lands at `/mnt/session/uploads/data.csv`, not at `/data.csv`:

```ts
{ type: "file", file_id: file.id, mount_path: "/data.csv" }
```

Parent directories in the path are created automatically. An entry with no `mount_path` lands at `/mnt/session/uploads/<file_id>`.